**Fixing a Mantle `403` that points to a permission**

When Claude Code gets a `403` from Amazon Bedrock's Mantle endpoint, read the error text before changing anything, because the fix depends on whether an IAM action appears in it. A named action tells you which permission to add, and the remedy is to give it to the IAM identity you use. Such an action starts with the prefix `bedrock-mantle:`. This fix applies only when the message actually names one; otherwise the issue can be model access for the AWS account.